`EVALUATION_PROMPT` is the system prompt in the Claude Cookbook "Tool evaluation" notebook (Python, `claude-sonnet-4-6`, published September 10, 2025). It instructs the agent to complete each task with the available tools and then to return three tagged sections, with the response placed last. Its opening rules read:

```text
When given a task, you MUST:
1. Use the available tools to complete the task
2. Provide summary of each step in your approach, wrapped in <summary> tags
3. Provide feedback on the tools provided, wrapped in <feedback> tags
4. Provide your final response, wrapped in <response> tags
```